A departure date such as `12/12/2024` can match the dd/mm/yyyy pattern perfectly and still be refused by a flight booking tool because it lies in the past. The format is captured by a regex in the tool's input JSON schema, but the rule that the date be in the future runs as code on the server and has no JSON schema form. SEP-1303, the Model Context Protocol (MCP) proposal from 2025-08-05, uses this gap to show that passing schema validation does not guarantee acceptance.